`foundry` is the Cargo feature that gives the Anthropic Rust SDK its client for Microsoft Foundry. Cargo features are optional parts of a crate, and the beta SDK keeps each cloud platform client behind one. After the feature is on, the module of the same name is imported from `anthropic::platforms`.

```bash
cargo add anthropic --features foundry
```

```rust
use anthropic::platforms::foundry;
```